**What is the Engineering plugin in the Claude marketplace actually for?**

Engineering is a plugin listed in the Claude plugin marketplace at claude.com/marketplace/plugins/engineering. Its listing describes it as a way to streamline engineering workflows and names five areas: standups, code review, architecture decisions, incident response, and technical documentation. The listing gives sample prompts for four kinds of task: reviewing a pull request, drafting an ADR (architecture decision record), writing a post-mortem after an outage, and summarizing commits and pull requests into a standup update. An "Add to Claude" button appears on the plugin's page.